Which model IDs can a migrated agent use? Among version 4 models, the choices are `claude-opus-4-8`, `claude-opus-4-7`, `claude-opus-4-6`, `claude-sonnet-4-6`, `claude-opus-4-5-20251101`, and `claude-haiku-4-5-20251001`. Version 5 IDs include `claude-opus-5-6`, `claude-opus-5-5`, `claude-opus-5`, `claude-sonnet-5-6`, `claude-sonnet-5-5`, `claude-sonnet-5`, `claude-haiku-5-5`, `claude-fable-5-2`, `claude-fable-5-1`, `claude-fable-5`, `claude-mythos-5-2`, `claude-mythos-5-1`, and `claude-mythos-5`. One more ID, `claude-mythos-preview`, completes the set. Together these are the models supported by Claude Managed Agents, the beta Claude Platform feature that replaces hand-written agent loops.